**Telling the agent which helpers exist**

Operations analyst Grace dropped two helper programs into a folder for her agent but never mentioned them in its instructions. The agent has been given no reason to use them.

For an Agent Skill, the `SKILL.md` instructions file should list bundled scripts so the agent knows they exist, each with a short description, and then give steps that run them:

````markdown
## Available scripts

- **`scripts/validate.sh`** — Validates configuration files
- **`scripts/process.py`** — Processes input data

## Workflow

1. Run the validation script:
   ```bash
   bash scripts/validate.sh "$INPUT_FILE"
   ```

2. Process the results:
   ```bash
   python3 scripts/process.py --input results.json
   ```
````

The list announces what is available, and the workflow gives the order and the exact commands. Every path is relative to the skill directory root, and the agent resolves it automatically, so Grace writes no absolute paths.